**Q: Any concrete build times from the Twilio Feature Factory?**

Michael Carpenter, the Twilio Director of Product who built the Feature Factory with Claude Code, reported two in Anthropic's customer Q&A. A self-service IVR (interactive voice response system) that used to take multiple iterations took 5 minutes and one pass. A full AI voice agent that takes pizza orders, with recording, transcription and SMS confirmation, took 10 minutes; the Q&A lists that agent as built in one iteration.

These are Carpenter's own figures. He presented them as the payoff of the Feature Factory's design, in which a pipeline of specialized subagents turns an idea into working code while hooks and custom skills capture knowledge along the way.